Diego copied his team's working model setting into a new Claude Code setup on Amazon Bedrock's Mantle endpoint. The DevOps engineer assumed any ID that worked on regular Bedrock would carry over. The value was an inference profile ID:

```text
us.anthropic.claude-sonnet-4-6
```

It won't work there. Mantle maintains a lineup of models separate from the standard Amazon Bedrock catalog, and inference profile IDs like this one are not accepted on it. Claude Code receives a `400` naming the ID, which signals that Mantle doesn't serve that model.

Connecting directly, Diego can switch to a Mantle-format ID that Mantle serves, or run Mantle alongside the Amazon Bedrock Invoke API so IDs in other formats go to that API. Behind a gateway, the operator says which IDs to use.